**I'm new to the Zoom Windows Meeting SDK, and authentication just isn't working for me. I don't even know where to look first. Is there some order I should go through?**

There is. The Windows Meeting SDK authentication guide in the partner-built Zoom plugin, found in Anthropic's knowledge-work-plugins repository, lists four troubleshooting steps in this order:

1. Check the JWT (JSON Web Token) that the app authenticates with, by printing its length and a short preview.
2. Verify the value that `SDKAuth`, the call that submits the token, returns.
3. Confirm that the `onAuthenticationReturn` callback, which delivers the authentication result, actually fires.
4. Test the network.

The guide ties two symptoms to specific causes. A non-zero `SDKAuth` return means the JWT format needs checking, and a callback that never fires means the app needs a Windows message loop.